Backoff with jitter, a cap on attempts, and a stored retry count make up the retry policy for a Claude eval runner facing 429 or overloaded errors. Retrying with zero delay multiplies cost invisibly under rate limits, and a single transient 429 can bring down the whole batch. Saving the retry count with each attempt lets the data show attempts run against attempts scored, rather than leaving that gap visible only on the bill.